Normal mode, which the study-plan skill of Anthropic's claude-for-legal Law Student plugin uses when an exam is 4 or more weeks away, divides the available weeks into three phases. The learning phase comes first and takes ~60% of the time. The drilling phase follows with ~30%, and the review phase closes the plan with the last ~10%.